The Remesh connector for Claude includes tools for creating and editing research conversations on the Remesh platform. Three names begin with create: `create_conversation`, `create_conversation_messages` and `create_sections`. Three begin with duplicate: `duplicate_conversation`, `duplicate_message` and `duplicate_section`. Two begin with delete: `delete_message` and `delete_section`. The tool `continue_auto_dg_flow` belongs to this group as well.